**Q: My plugin has hooks as well as slash commands. I assume a command has to call a hook explicitly for it to run?**

No. As the command-development skill of the plugin-dev plugin (anthropics/claude-plugins-official) describes it, plugin hooks execute automatically on tool events. A Claude Code slash command coordinates with them in other ways. It can prepare state for hooks to process. It should document the expected hook behavior, and it should guide Claude on interpreting the output that hooks produce. The skill frames all this as designing commands that work with plugin hooks, and it points to its `references/plugin-features-reference.md` file for examples of commands that coordinate with hooks.